# Glossary: terms that decide how per-message effort behaves

These entries cover per-message effort, the Claude Messages API beta (header `mid-conversation-output-config-2026-07-01`, select models) for switching effort level partway through a conversation.

**Top-level effort.** The `output_config.effort` value on the request itself. A per-message change leaves it exactly as it was.

**Effort-only system message.** The entry in the `messages` array that makes the change. Its role is `system`, its `content` is empty, and the level sits in its own `output_config.effort`:

```json
{"role": "system", "content": [], "output_config": {"effort": "low"}}
```

**New input.** The property of a `user` turn that lets a new level begin. A turn containing nothing except `tool_result` blocks lacks it, so returning tool output never starts the level.

**Starting turn.** The `user` turn whose reply is the first to use the new level. Position determines it. With the system message directly behind a `user` turn that has new input, that very turn is the starting turn and Claude answers it at the new level. In any other position, after an `assistant` turn for instance, the starting turn is the next `user` turn that brings new input.

**Placement.** The effort-only message is added behind all content that earlier requests have already sent, and later requests must repeat it in the same spot.

**Neighboring system message.** A `system` message with content that sits beside the effort-only one. In that arrangement the placement rules for mid-conversation system messages bind both messages, including the empty one.